Someone building a grant-deadline tracker knows exactly which three funding sites the agent must read. A sentence in the system prompt naming those sites is the current workaround. Claude Managed Agents has configuration for this. When the sites a web tool needs are known in advance, they go in that tool's `allowed_domains`; the web tools are `web_fetch`, which reads a URL, and `web_search`, which finds pages.

There is a second place to list them if the environment (the sandbox config) uses `limited` networking. In that case the same sites also belong in the environment's `allowed_hosts`, because `limited` confines the web tools to those hosts. The second list has a wider effect: a host in `allowed_hosts` is also opened to the sandbox, the container where the agent's tools execute. Adding the three funding sites there makes them reachable from the sandbox as well.